**Recording which CSV a new session should work on**

A Python application starts a Claude Managed Agents session (beta) that will run in a self-hosted sandbox and process `data.csv` from an S3 bucket. The sandbox launcher must later discover that path so it can stage the file before any tool runs. The application saves the path at the moment it creates the session:

```python
session = client.beta.sessions.create(
    agent=agent.id,
    environment_id=environment.id,
    metadata={"input_file": "s3://my-bucket/data.csv"},
)
```

The dictionary given as `metadata` to the Python SDK's `client.beta.sessions.create` is what carries the reference.